**Reconciling instead of widening the polling overlap**

An integration that polls the Compliance API for a Claude Enterprise organization's local sessions (those on users' machines) could guard against missed activity by stretching the overlap between `updated_at.gte` windows. A more thorough method is to revisit an older window periodically and reconcile it. The method works because direct retrieval is free of the lag that can affect `updated_at` in list results. Exact knowledge of the newest retained call comes from fetching the session at `GET /v1/compliance/apps/sessions/local/{session_id}` or its transcript at `GET /v1/compliance/apps/sessions/local/{session_id}/messages`.